**Q: Gateway route for the Claude Office add-in: do I need Azure admin consent for the gateway connection?**

Not unless you also opt into per-user config. Gateway authentication in the Claude Office add-in is token-based, using the `gateway_token` value, rather than Entra-based. The claude-for-msft-365-install setup wizard therefore takes gateway admins past Step 2, Azure admin consent, and on to Step 3, where they decide what is org-wide and what is per-user. If you choose per-user config there, you return to Step 2 and complete the consent. A gateway token that varies per user is one such case, because it goes in per-user config instead of the manifest.